The Web Component View runbook of the Zoom plugin for Claude, kept in Anthropic's knowledge-work-plugins repository, ends its fast decision tree with an entry on random event behavior. According to the runbook, this symptom in a Zoom Meeting SDK integration points to event listeners that were attached multiple times or detached too early. Both causes concern how listeners are added and removed over the life of the app.